A mobile developer named Chidi notices that Claude Code can read the shared design-system repository, yet that repository is missing from the list of names in the access record his administrator sent him. He wonders whether the record is incomplete.

He is looking at the wrong list. The record is the Compliance API activity `ccr_agent_proxy_profile_created` (from GET `/v1/compliance/activities`), written when an agent proxy profile, a reusable bundle of access policy, is created. In a `github_access` entry, `repos`, `repo_ids` and `repo_count` cover only repositories that the profile can both read and write to.

Repositories that it can read but not write to appear in `read_only_repo_ids`, as numeric GitHub repository IDs, so Chidi searches there by number. That list includes at most 100 IDs, and `read_only_repo_count` gives the full number. When the profile has no read-only repositories, `read_only_repo_count` is not included.